A runbook for a laundromat-equipment support bot lists cURL commands that check the company's Amazon S3 bucket for Claude's safety data. The author copied the headers from an unrelated script and wants the right ones written at the top.

These are Admin API requests for customer-owned storage in Enterprise Frontier Safeguards (beta), and each one sends three headers:

```bash
-H "anthropic-version: 2026-10-21" \
-H "anthropic-beta: efs-2026-10-01" \
-H "authorization: Bearer $ANTHROPIC_AUTH_TOKEN"
```

`$ANTHROPIC_AUTH_TOKEN` holds an access token with the `org:admin` scope, belonging to an account that has the admin role. The runbook should also carry a troubleshooting line: this token is short-lived, so when a request comes back with a 401 error, get a new token and run the command again.